**Correcting a soil reading after the fact**

A vineyard-management app discovers that an early soil-sensor reading was in the wrong units. The developer wants to fix that tool output in the stored history, and also to delete a still-pending irrigation simulation that sits before a conversation summary.

Both changes are risky in a Claude Messages API conversation that combines async tools with preserved thinking, which runs a prefix check on the earlier conversation. Among the edits that can fail the check:

* Editing a result that comes before a response with a thinking block
* After a compaction summary, dropping or editing a call that was still running at that point, or that call's latest result before it

The outcome of a failed prefix check depends on the model, so behavior seen on one model doesn't settle it for another. The developer leaves the soil result and the simulation call untouched and states the corrected units in a new message.